Demo day at a coworking space: the developer of a room-booking agent upgrades the server an hour before the presentation, starts it again, and finds no agents and none of the rehearsed conversations.

Nothing is broken. Self-hosted Claude Managed Agents, in which you run the server yourself, has no database by default. In that configuration the server holds agents, sessions, and session history in memory, and a restart erases all of it.

For data that must survive an upgrade or a reboot, the developer sets up a database, and the server stores agents, sessions, and session history there. Sessions and their history then stay until someone deletes them, since the server doesn't remove a session because of its age. The log, traces, and metrics don't go in the database; the server keeps no log files and stores no traces or metrics.